The model picker in Claude Desktop offers Claude for Government users two choices that affect how far their allowance goes: the model and the **Effort** level. For simple work, a smaller model or a lower **Effort** level helps the allowance last. The model should be picked before starting, because changing either the model or the **Effort** level in a long conversation can use extra allowance.